**Q: I have to defend these numbers to my plant manager. What does the internal cost sheet from Claude for Manufacturing's quote-build skill contain?**

It holds the cost buildup with every source, and each rate's value shown against where it came from: `MFG_LABOR_RATE`, the plant profile confirmed by a named person on a date, or a plant profile placeholder. Hours appear per operation with their rung (the level of the skill's hours ladder that supplied them), path, cutting data basis, setup and run, range, variance and drivers. The comparable prior jobs, the margin line and the figures block of computed numbers are there too.

Any assumption that reveals pricing policy, such as which margin rule is configured for which customer, is internal and must never sit inside the customer quote.